**Q: Is there a way to get Claude working with Anrok? We use it for tax and I'd like to ask questions about our data without clicking around.**

Yes. Anrok has a plugin listed in the Claude marketplace at claude.com/marketplace/plugins/anrok, and its one-line description is "Read and update Anrok tax data." That wording covers two directions: Claude can look up what is stored in Anrok, and it can also make changes there. The listing has an "Add to Claude" link and names 24 tools, with examples such as get_nexus_status for a lookup and create_customer for a change.